A readable dump of a Claude organization's rate limits has one heading line per group and one indented line per limiter. In Python, the heading combines `entry.group.type` with the comma-joined models, skipped for groups whose `models` is `null`. Each indented line shows `limit.type` and `limit.value`.

```python
import anthropic

client = anthropic.Anthropic()
rate_limits = client.organization.rate_limits.list()

for entry in rate_limits:
    models = f" ({', '.join(entry.models)})" if entry.models else ""
    print(f"{entry.group.type}{models}")
    for limit in entry.limits:
        print(f"  {limit.type}: {limit.value}")
```

Extra pages load during iteration. The entries come from the Rate Limits API, part of the Admin API, through the SDK method `client.organization.rate_limits.list()`.